**Q: How long do our Standard and Premium seats on Claude Enterprise last? And could we switch to the new seat model early if we wanted to?**

They last until your next contract renewal. At that point a seat-based Claude Enterprise plan moves to the usage-based model with a single Enterprise seat, which is priced per user per month, billed annually, and includes Claude on web, desktop, and mobile along with Claude Code.

To migrate before the renewal date, contact your Anthropic Contact or Anthropic's Sales team. Whenever the move happens, first review your organization, group, and individual spend limits in **Organization settings > Usage**. Afterward they count all usage instead of only usage credits, so low limits can quickly block users.